A data team at an online grocer wants a small trend chart of each analyst's Claude Enterprise spending per day. Their stopgap runs a nightly job and stores snapshots to subtract later.

The cost endpoint of the Usage and Cost Analytics API returns the daily series directly when `time_bucket_width` is `"1d"`. In the Python SDK's `client.beta` namespace, two weeks look like this:

```python
client = anthropic.Anthropic()

cost_rows = client.beta.organization.analytics.cost.list(
    starting_at="2026-06-09T00:00:00Z",
    ending_at="2026-06-23T00:00:00Z",
    time_bucket_width="1d",
    actor_types=["user_actor"],
    group_by=["actor"],
    limit=1000,
)
```

Each member has one row for each day with usage, dated by the row's `starting_at`. The chart should therefore not assume 14 rows per analyst. Going through every page is necessary to collect each member's full series. The Admin API key must hold the `read:analytics` scope.